**Controlling the `opus`, `sonnet` and `opusplan` aliases**

Claude Code lets a model be referred to by an alias such as `opus`, `sonnet` or `opusplan`. Controlling those aliases is the job of two environment variables, `ANTHROPIC_DEFAULT_OPUS_MODEL` and `ANTHROPIC_DEFAULT_SONNET_MODEL`. For anyone customizing the status line, the value `exceeds_200k_tokens` became part of its input at the same time. Both additions date from Claude Code 1.0.88.